**Updating guidance at turn ten of a running session**

A support assistant may reach a point where it needs a new instruction, or where a different set of tools fits the next step. Claude Sonnet 5.6 allows both in an ongoing Messages API conversation: the application can insert a system message, and a beta capability lets it change the tools. Developers upgrading from Claude Haiku 4.5 or from Claude Sonnet 4, 4.5, 4.6 or 5 gain these options with the move. Together they are known as mid-conversation changes.